An animation studio is adding two more links between Claude and internal tools. The render-queue one goes on a cluster run through Argo CD, and the asset-library one goes on a Linux box with Docker Compose. Each machine already runs an earlier link, and the developer wonders where a fresh name gets entered.

Both are installs of the Claude Enterprise MCP tunnel stack, and each needs a name other than the existing `mcp-tunnel`, since reusing it can replace the running stack. Suppose the name is `mcp-tunnel-3`.

On Argo CD, she gives that name to the Application and to its namespace.

On Docker Compose, the name belongs to the deployment directory, the one holding `docker-compose.yaml`. Compose names a project after its directory, so a directory called `mcp-tunnel-3` gives the new install its own project.